# Code review: a boto3 script that calls Claude Haiku 4.5 on Amazon Bedrock

A teammate submitted this Python draft, noting that `catalog_model_id` was copied from the main model catalog page of the AWS Bedrock console.

```python
import boto3

client = boto3.client("bedrock-runtime", region_name="us-west-2")
user_message = {"role": "user", "content": "What's 1+1?"}
response = client.converse(modelId=catalog_model_id, messages=[user_message])
print(response)
```

**Client creation: approved.** After `pip install boto3`, this is the correct way to create a client for the Bedrock runtime service.

**Model identifier: change requested.** Use an inference profile ID, which lets AWS route the request to a region that hosts the model. These IDs are listed in the console under "Cross-region inference", so copy from there instead of the catalog page. For Claude Haiku 4.5 the ID is `us.anthropic.claude-haiku-4-5-20251001-v1:0`.

**Message content: change requested.** The draft passes `content` as a bare string, but a Bedrock message takes a list. One message can mix text, images and other media types, such as a png image block with source bytes and then a question about it. A text-only question becomes a list with one `{"text": ...}` item.

**Output: change requested.** Printing `response` shows a lot of metadata along with the answer. Index into the structure to get just the generated text.

The revised script:

```python
import boto3

client = boto3.client("bedrock-runtime", region_name="us-west-2")
model_id = "us.anthropic.claude-haiku-4-5-20251001-v1:0"

user_message = {
    "role": "user",
    "content": [
        {"text": "What's 1+1?"}
    ]
}

response = client.converse(modelId=model_id, messages=[user_message])
print(response["output"]["message"]["content"][0]["text"])
```